Kenji is developing two Claude Code plugins side by side and is tired of typing a `--plugin-dir` flag for each folder at every launch. He wants to name the folders once per terminal and then just run `claude`.

`CLAUDE_CODE_PLUGIN_DIRS`, available in Claude Code v2.1.280 or later, lists plugin directories to load for the session. Each is loaded the way a `--plugin-dir` flag loads it. Paths are separated with `:` on Unix or `;` on Windows.

```bash
export CLAUDE_CODE_PLUGIN_DIRS="/opt/plugins/lint-helper:~/dev/release-notes"
claude
```

Every path must be absolute or start with `~`, because Claude Code skips relative paths. An entry such as `./release-notes` would not load. On his Windows machine, Kenji sets the variable in PowerShell with semicolons:

```powershell
$env:CLAUDE_CODE_PLUGIN_DIRS = "C:\plugins\lint-helper;C:\plugins\release-notes"
claude
```